A synchronization process for custom Agent Skills is something each organization has to implement for itself when it deploys Skills on more than one surface. The surfaces are the Claude API, claude.ai and Claude Code, and custom Skills do not sync among them. The process exists to keep the separate copies consistent. Its starting point is Git, where the Skill source files should be maintained as the single source of truth.